**Cyber Verification Program limits on Amazon Bedrock**

The Cyber Verification Program (CVP) on Amazon Bedrock is, for now, available only to organizations that have a data retention exemption for Claude Fable or Claude Mythos models, and the exemption must cover CVP. The cause is that CVP requires human review of automated safety flags by default, which Bedrock does not yet support. An organization can ask its Anthropic account team whether its exemption covers CVP.